After a reorganization, an HR systems developer has to update hundreds of Zoom user records and plans to fire off all the updates together. The rate-limits reference in the Zoom plugin from Anthropic's knowledge-work-plugins repository warns that bursting all requests at once with `Promise.all` may hit the rate limit. It recommends distributing requests over time, and its example loops through the users with `sleep(100)`, a pause of 100 ms, between requests.

```javascript
// DON'T: Burst all requests at once
await Promise.all(users.map(u => updateUser(u)));  // May hit rate limit

// DO: Distribute over time
for (const user of users) {
  await updateUser(user);
  await sleep(100);  // 100ms between requests
}
```

In the loop, each update finishes before the pause begins, so only one request is active at a time. Spacing matters because many of Zoom's limits are counted per second.